**Single sign-on (SSO) for the Claude Console**

Single sign-on (SSO) is something an organization can configure for the Claude Console. Once it has been configured, members of that organization are redirected to their SSO provider when they attempt to log in. The redirect has two conditions: the person must be a member of the organization, and the organization must have set up SSO for the Console.